Claude Code 2.1.339 reverted a fix that had shipped in version 2.1.337. The earlier fix addressed repeated refused requests in cloud sessions that had reached a usage limit. Anthropic's changelog gives the reason for undoing it: the fix could make Claude start again after the user had pressed Stop.